**Q: A plugin that Claude Desktop mounts by path seems to have lost its `allowed-tools`. Is that a bug in Claude Code?**

It's a deliberate change if your organization uses a particular managed setting. Claude Code 2.1.305 (October 20, 2026) changed plugins that Claude Desktop mounts by path so that they no longer keep their `allowed-tools` when the organization's managed settings set `allowManagedPermissionRulesOnly`. Two conditions have to hold together: the plugin is mounted by path by Claude Desktop, and `allowManagedPermissionRulesOnly` is set in managed settings. Ask whoever maintains your organization's managed settings whether it is set. If it is, and you are on 2.1.305 or later, the missing `allowed-tools` is the expected behavior.